**Writing a Go service on Claude Managed Agents. What's the field for a file's location in the sandbox, and can I leave it unset?**

In Go it's `MountPath`, the same spelling C# uses. Java and PHP call it `mountPath`, and Python code passes `mount_path`. Whatever the spelling, the field on a file resource is optional, so leaving it out is fine. A file mounted without one is placed at `/mnt/session/uploads/<file_id>` in the session's sandbox.

Do pay attention to what the upload is called. Give the uploaded file a descriptive name so that the agent can identify it: `quarterly_sales.csv` says far more than `tmp1.csv`. Claude Managed Agents is a beta feature, with the beta header `managed-agents-2026-04-01`.